**Q: Zoom plugin, S2S OAuth Redis example: how does a route handler get hold of the token?**

Through `req.headerConfig`. In the Server-to-Server OAuth with Redis example from the partner-built Zoom plugin in anthropics/knowledge-work-plugins, the `tokenCheck` middleware runs before the handler and attaches the access token to the request object:

```javascript
req.headerConfig = {
  headers: {
    Authorization: `Bearer ${token}`
  }
};
```

The route handler then passes that object along when it makes its Zoom API request. The handler that lists users does it this way, with `ZOOM_API_BASE` set to `'https://api.zoom.us/v2'`:

```javascript
const response = await axios.get(
  `${ZOOM_API_BASE}/users`,
  req.headerConfig // Token from middleware
);
```

The example's handlers do not read Redis or request tokens themselves. They use the header that the middleware has prepared.